Half of a librarian's configuration works and half doesn't. She keeps the reference notes for a public library's catalog assistant up to date, yet she can't even read the assistant's skill.

The Anthropic Terraform provider applies role limits unevenly across Claude Managed Agents resources on the Claude API. A login needs no developer role for memory stores and memories, so her user role is enough for `anthropic_beta_memory_store` and `anthropic_beta_memory`, both of which call beta APIs. Skills are stricter: `anthropic_skill` requires at least a developer role from a login, even for reading.

She considers swapping her login for a personal key scoped to the workspace. That wouldn't get around the limit, because such a key is bound by her role as well, including on skills and on reading environments. To work with the skill through her login, she needs at least a developer role.